Ingrid, an operations lead at an online retailer, has been postponing a credential change on her MCP tunnel until 3 a.m. because she assumes that swapping the secret will knock every live connection offline.

Rotation through the Claude Admin API endpoint `POST /v1/organizations/tunnels/{tunnel_id}/rotate_token` does not sever established connections. The previous token becomes invalid for new connections only, so whatever is connected at the time stays connected.

The risk comes later. A connector that is restarted after the rotation must use the new token value, which the call returns. If Ingrid rotates at noon and a connector restarts that evening still configured with the old value, its new connection would rely on an invalidated token. She should update the connector's configuration right after rotating.

The endpoint is deprecated in favor of `/v1/tunnels` on the Claude API and will be removed after a migration window.